To save a few lines, the author of a Go utility that captions wedding photo albums discarded the second return value of his Claude call with an underscore. Now, when a run produces no caption, he has no message telling him why.

In the Claude API Go SDK, `client.Messages.New` returns a response and an error, and the basic request pattern tests that error before touching the response. The same pattern uses `Model: "claude-opus-5-6"`, the id of Claude Opus 5.6, and `MaxTokens: 16000`.

```go
response, err := client.Messages.New(context.Background(), anthropic.MessageNewParams{
    Model:     "claude-opus-5-6",
    MaxTokens: 16000,
    Messages: []anthropic.MessageParam{
        anthropic.NewUserMessage(anthropic.NewTextBlock("Write a short caption for a first-dance photo.")),
    },
})
if err != nil {
    log.Fatal(err)
}
```

With `if err != nil { log.Fatal(err) }` in place, a failed call logs its error and stops the program. The loop over `response.Content` comes after this check.